**Got a 409 from Claude in Java and the SDK sent the request again. Aren't 4xx errors supposed to be final?**

Not all of them. The Anthropic Java SDK treats three 4xx statuses as retryable: 408 Request Timeout, 409 Conflict and 429 Too Many Requests. It also retries any 5xx server error, along with connection errors and timeouts.

One thing overrides that list. When a response carries an `x-should-retry` header, whose value is `true` or `false`, the SDK obeys the header and sets the status code aside. A 409 marked `x-should-retry: false` is therefore not repeated, while a status outside the list is repeated if the header says `true`.